**The shortcut of probing the always-passing endpoint**

To stop database blips from taking the Claude apps gateway out of rotation, Arjun, an infrastructure engineer, pointed the readiness probe at the liveness endpoint, `/healthz`. The next Postgres outage passed with replicas still receiving traffic, and he considered the matter closed.

The shortcut does keep replicas passing through an outage, but it has a cost. `/healthz` never reports not-ready. A replica whose Postgres connection doesn't recover keeps passing the check too, so the probe gives the orchestrator no signal to remove it.

The readiness grace period has a time limit instead. With the probe on `/readyz` and `store.readiness_grace_seconds` set longer than a failover takes, for example `300`, a replica reports ready for up to that long after the store stops answering. Arjun upgrades every replica to Claude Code v2.1.282 or later, adds the setting, and moves the probe back.